**Q: I'm on Linux, and I remember Claude Desktop being Mac and Windows only. Am I stuck? My laptop also has an older install, and I'm not sure it's current.**

You aren't stuck: Claude Desktop is available for macOS, Windows, and Linux. Download the version for your operating system from claude.ai/download and install it.

On the laptop where Claude Desktop is already installed, click the Claude menu and select "Check for Updates..." to verify that you are running the latest version. Do this check before you set up local Model Context Protocol (MCP) servers such as the Filesystem Server, since confirming the latest version is part of the preparation for an existing installation.